A postdoc in a genetics lab keeps a log of her week and finds that most hours went to chores rather than to thinking about her results. She wants one tool that can help from the first plan to the final explanation, without her scripting every step.

Claude Science is Anthropic's app for this kind of work. It is an agentic research app for the digital workflows core to scientific progress, covering planning research, running analysis, and explaining the results. She would work with it entirely through natural language, telling Claude what she needs in ordinary sentences. Anthropic describes Claude Science as an "AI daily driver" that takes the toil out of science, so that researchers spend their time on the work only they can do.